**Repeating an MCP tool call and diffing two calls**

When you want to see how two calls to the same MCP tool differed in input and output, the MCP Inspector web client can diff them: tick both runs in the Tools tab's History panel and select **Compare**. To repeat a call without retyping anything, use **Re-run** on a past entry, which refills the form with that run's arguments and sends them once more. Both depend on the session's history, which disconnecting or switching servers clears.